# Questions admins ask about connectors, plugins and hardening in Claude Cowork

These answers apply to an enterprise deployment of Claude Cowork, the Claude product to which users hand multi-step tasks and from which they get finished deliverables.

**What do connectors add?**
They let Claude Cowork reach the tools that teams already use, including Slack, Google Workspace and M365. Through them Claude can read, search and act on real work data.

**Where are connectors configured, and which should come first?**
Admins configure them in the admin console, under the organization's connector settings. Begin with the tools where your users already do their work. People who can connect their everyday tools on day one generate fewer support requests and onboard faster.

**How are plugins different?**
Connectors provide access to tools, while plugins are how you curate the Claude Cowork experience for your organization. With a seeded private plugin marketplace, users find high-value workflows waiting on the first day and don't have to begin from scratch.

**What plugin work belongs before launch?**
Seed the private marketplace if that applies to your organization, configure distribution policies, and pre-approve plugins.

**Which security controls harden the deployment?**
There are three: network egress allowlists, desktop extension allowlists and mount controls.

**Are all three in the admin console?**
Two of them are. Network egress allowlists are under the organization's Capabilities settings, and desktop extension allowlists are under its Connectors settings. Mount controls are set outside the console, through your MDM (mobile device management) tool.